**`cma-server files audit` and the last steps of a restore**

```
cma-server files audit
```

This command lists the files whose contents are gone, and you run it at the end of a self-hosted Claude Managed Agents database restore if you use the Files API. Before that, start a session with an agent that isn't paused, and start your applications again if it can run a command. Ask the creators of scheduled deployments that you paused to unpause those they still want. The database whose name ends in `_upgraded` still holds what clients wrote after the backup; drop it once you no longer need that.